Incognito chats, the temporary Claude conversations that aren't saved to chat history or to Claude's memory, are available to all Claude users. The feature covers the Free, Pro, Max, Ultra, Team, and Enterprise plans. Someone on the Free plan can start an incognito chat, and so can a member of an organization on Team or Enterprise.